**Q: Okay, my Python client credentials provider is configured. How do I actually connect to the MCP server with it and list tools?**

In the MCP Python SDK, the provider is attached to an `httpx2` HTTP client as `auth`, that HTTP client goes to `streamable_http_client`, and the resulting transport goes to `Client`:

```python
import asyncio

import httpx2

from mcp import Client
from mcp.client.streamable_http import streamable_http_client


async def main() -> None:
    async with httpx2.AsyncClient(auth=provider) as http_client:
        transport = streamable_http_client(
            "https://mcp.example.com/mcp",
            http_client=http_client,
        )
        async with Client(transport) as client:
            tools = await client.list_tools()
            print("Available tools:", [t.name for t in tools.tools])


if __name__ == "__main__":
    asyncio.run(main())
```

Here `provider` is either a `ClientCredentialsOAuthProvider` (client secret) or a `PrivateKeyJWTOAuthProvider` (JWT private key); the connection code is the same for both. The SDK obtains and refreshes the access token automatically.